**Inverse colors for a button in a Claude MCP App**

A button that shows `#FFFFFF` text on `#141413` in light mode, and `#141413` text on `#FAF9F5` in dark mode, results from two host tokens available to MCP Apps, the interactive interfaces inside Claude conversations. Those tokens are `color-text-inverse` and `color-background-inverse`. A weight of 600 comes from `font-weight-semibold`, and 8px corners come from `border-radius-md`. The example class `.button` combines all four:

```css
.button {
  background: var(--color-background-inverse);
  color: var(--color-text-inverse);
  font-weight: var(--font-weight-semibold);
  border-radius: var(--border-radius-md);
}
```